# Worked Example: Posting a CI/CD Notification to a Zoom Channel

Suppose a team wants its build pipeline to post a line of text in a Zoom Team Chat channel. For notifications from scripts or CI/CD, and for automating messages as a user, the Zoom plugin's `build-zoom-team-chat-app` skill recommends the Team Chat API. This is Zoom's user-type integration, so the message will show up as sent by a real authenticated user.

**Credentials.** The developer copies the Client ID and Client Secret from the app's page in the Zoom Marketplace, under App Credentials → Development. Zoom's bot-type Chatbot API needs the same two values.

**Authentication.** The Team Chat API requires User OAuth with the `authorization_code` flow. Zoom's authorize URL is `https://zoom.us/oauth/authorize`, and its token URL is `https://zoom.us/oauth/token`. If a request to `/oauth/token` comes back with a 404 or HTML, the skill says to use `https://zoom.us/oauth/token`. The scopes that it lists for this API are `chat_message:write` and `chat_channel:read`.

**The call.** Team Chat API endpoints fall under `/v2/chat/users/...`, and sending a message uses `POST https://api.zoom.us/v2/chat/users/me/messages`. With the OAuth token stored in `accessToken`, the request looks like this:

```javascript
const response = await fetch('https://api.zoom.us/v2/chat/users/me/messages', {
  method: 'POST',
  headers: {
    'Authorization': `Bearer ${accessToken}`,
    'Content-Type': 'application/json'
  },
  body: JSON.stringify({
    message: 'Hello from CI/CD pipeline!',
    to_channel: 'CHANNEL_ID'
  })
});
```

The `message` field holds the text, and `to_channel` identifies the destination channel.